**Scanning an Organization's Own Code with a Frontier Model**

Anthropic published "Preparing your security program for AI-accelerated offense" in the same week that it announced Project Glasswing, its effort to put the cybersecurity capabilities of Claude Mythos Preview to defensive use. The guidance separates two kinds of vulnerability. Patching deals with known flaws in the software an organization depends on. The organization's own codebase holds unknown flaws, which that patching does not address.

Anthropic's argument for scanning that code with AI is that most long-running production code has been reviewed many times by humans but never examined by a frontier model. This kind of analysis tends to surface issues that earlier reviews overlooked, and doing it proactively can identify vulnerabilities within reach of modern large language models before attackers discover them.

Exposure sets the order of work. Scanning begins with code that parses untrusted input, enforces an authentication or authorization decision, or is reachable from the internet, because findings on those paths are the most likely to matter. Legacy code belongs in scope too. Code that predates current review practices, or whose original authors have moved on, often has had the least recent scrutiny and has the most to gain from a fresh pass.

The results differ from those of static application security testing (SAST). According to Anthropic, a well-structured model scan of older code typically produces fewer findings than a SAST rollout, but a higher share of them are real, so engineering time for fixes should be planned.

For sizing the effort, the guidance suggests starting with one internet-facing service that has few current owners and scanning its input handling and auth logic. The agent runs in isolation, and a verification step ensures that the team acts on confirmed findings. That one service, done properly, is a reasonable basis for estimating what a broader program will cost.